Expedited removal is the Model Context Protocol (MCP) exception to the twelve-month minimum deprecation window for specification features. It allows the window to be shortened when the feature presents an active security risk, that is, a vulnerability with a published advisory or documented in-the-wild exploitation and no in-place mitigation. A floor still applies: the shortened window must leave at least ninety days between the feature becoming Deprecated and its earliest removal. Core Maintainer approval is required.